**Q: What happens if Claude Science's sandbox won't start on the machine I SSH into? Am I stuck?**

Not necessarily. The sandbox limits which files and sites code can reach, and when it can't start on a machine connected over SSH, Claude can run analysis code without it. With Claude desktop app version 19.28495 or later, the app asks whether to run code there without a sandbox, and you select **Allow**.

That prompt doesn't appear everywhere. The app shows it only in chats that you write in the desktop app. You won't see it in the new version of projects, and it is also absent from most chats on Team and Enterprise plans.